The Overstappen.nl plugin, listed in the Claude marketplace for comparing Dutch energy contracts, describes two kinds of request that a user can make. One is asking for the cheapest energy supplier for the user's own consumption. The other is receiving personal advice on switching. Its listing states that both can be done without leaving the chat.